Result processing is one reason programmatic tool calling works on the Claude API. In this feature, Claude writes code that calls tools inside a code execution container (tool version `code_execution_20260120` or later, on supported models such as Claude Opus 5.5). That code can filter a large tool output, aggregate it, or write it to a file. The context window receives only the final output of the code, and the individual tool results are not added to it.